A preserved-thinking migration fixes Claude API integrations that edit content already sent and thereby invalidate `thinking` blocks on models such as Claude Fable 5.2. It begins by establishing three things: the scope, the quality bar and a baseline. All three are stated at the top of the migration report. The baseline does not need a value at the start and can be marked as pending until it is measured later.